The review role is how Anthropic reads Safety Cases and your Safety Case Responses in an Amazon S3 bucket under Enterprise Frontier Safeguards (in beta). Anthropic can read the same two items in a Google Cloud Storage bucket. With either kind of bucket, two limits hold for Anthropic's identities. They can't read your Transcripts, the readable copies of prompts and responses, and they can't write or change your Safety Case Responses.